**Where does the `iss` claim in a SPIRE token come from? I can't find it in my fetch request.**

It comes from the server, not from the request. SPIRE Server's `jwt_issuer` setting in `server.conf` becomes the `iss` claim of each JWT-SVID (signed workload identity token) that the server issues.

For Workload Identity Federation with the Claude API, Anthropic compares that claim with the federation issuers you have registered. Set `jwt_issuer` to the public URL of the SPIRE OIDC Discovery Provider, the helper that publishes the discovery document and signing keys:

```text server.conf
server {
    jwt_issuer = "https://oidc-discovery.prod.example.com"
    # ...
}
```

Then register the identical URL with Anthropic as the federation issuer's `issuer_url`.